**I'm building a caption panel with the Zoom Video SDK for Web, and I'm a bit lost. How can I tell whether a line of transcribed text is finished or still going to change?**

Check the `done` flag in the payload of the `caption-message` event. A value of `done=false` marks an interim result, meaning text that is still updating. A value of `done=true` marks the final transcription. The Zoom plugin's live transcription guide, in Anthropic's knowledge-work-plugins repository, handles the two cases differently: interim text is updated in place, and final text is displayed permanently.

```javascript
client.on('caption-message', (payload) => {
  const { displayName, text, done } = payload;

  if (done) {
    addFinalTranscription(displayName, text);
  } else {
    updateInterimTranscription(displayName, text);
  }
});
```

In the guide's React example, interim lines are styled in grey italics to set them apart from final ones.